Elena, a technical writer, manages a repository of product guides. The automated reviewer keeps putting its red marker on issues her team considers minor.

Code Review in Claude Code calibrates its 🔴 Important severity for production code by default, and a docs repository, config repository or prototype might want a much narrower definition. Elena can redefine it in `REVIEW.md`, the review-only instructions file, by stating which classes of finding are Important and which are Nit, the label for minor comments, at most:

```markdown
## What Important means here

Reserve Important for broken links and incorrect commands.
Style and wording suggestions are Nit at most.
```

The same file can escalate, for example by treating any `CLAUDE.md` violation as Important. She uses the root file with a protected default branch, which some of these instructions need.